**Per-message effort: models, platforms, and dates**

Per-message effort lets a conversation change its effort for later turns while the prompt cache is preserved. It entered beta for Claude Opus 5, Claude Fable 5.1, and Claude Mythos 5.1 in two steps: the Claude API on September 1, 2026, and Google Cloud on September 3, 2026. Using it takes the `mid-conversation-output-config-2026-07-01` beta header, plus a message inside `messages` that has `role: "system"` and carries `output_config.effort`.